**Q: `user.define_outcome` returned 400. The same event was accepted earlier while the agent was working. Why?**

Look at the session's status when you sent it. In a Claude Managed Agents (beta) session with async tools, the `user.define_outcome` event is treated differently in two states:

- At `running`, the event waits until the turn ends.
- At `requires_action`, the event gets a 400 error.

So the earlier event was held for the end of the turn, and the later one probably arrived at `requires_action`. Check the status before sending, and hold the event while the session is in that state. An outcome evaluation also waits until the turn ends.